`allOf` triggers a 400 error in Claude structured outputs under two conditions. The first is a list of two or more schemas in which one directly contains `$ref`, `anyOf`, or a further `allOf`. The second is a conflict among the schemas, such as these mismatched `type` values:

```json
{ "allOf": [{ "type": "boolean" }, { "type": "array" }] }
```

Both conditions apply to JSON outputs and to strict tool use (`strict: true`). Claude 5.5 and earlier models differ in some rules and limits.